**Q: We already track what goes into our software builds. Is there an equivalent inventory for the models themselves?**

A: The equivalent is an AI Bill of Material (AI-BOM). As Anthropic's "Zero Trust for AI Agents" guide describes it, the concept extends software composition analysis to AI components by tracking model provenance, training dataset lineage and fine-tuning parameters. OWASP has an AI-BOM that extends its CycloneDX ML-BOM and is available as a web tool.

The guide recommends integrating an AI-BOM into the supply chain security processes you already run, so that model components are treated with the same rigor you apply to code dependencies.